`ZoomCobrowseSDK.init` initializes the Zoom Cobrowse SDK on the customer side. It takes a settings object and a callback that receives `success`, `session` and `error`. In the zoom-cobrowse-sdk skill's example, the page keeps the session object, later fetches a customer JWT (`role: 1`) from the token server, and starts cobrowsing by passing that JWT to the session's `start` method as `sdkToken`.

```javascript
let sessionRef = null;

ZoomCobrowseSDK.init(settings, function({ success, session, error }) {
  if (success) {
    sessionRef = session;
  } else {
    console.error("SDK init failed:", error);
  }
});

// after fetching the customer JWT
sessionRef.start({ sdkToken: token });
```